**A harmless coding request comes back blocked**

When an ordinary coding request to Claude Fable 5.1 is blocked, the cause may be a safeguard false positive from the model's safety classifiers. Such mistakes happen less often than they did with Claude Fable 5 at launch, but they have not disappeared. Asking the model to find vulnerabilities in source code is allowed. The marker of a blocked request in the Claude API response is the stop reason value `stop_reason: "refusal"`.